**Q: How does the social-content-engine skill keep the captions sounding like the owner? And do emails get a Canva design too?**

The skill's worked example, in Anthropic's small-business plugin, has Claude anchor on the business's voice profile before each caption, not just the first. That profile, kept in `shared/voice-profile.md`, describes how the owner writes. For Ray Okonkwo of the sample HVAC company, it means short sentences, contractions and "the work" in place of "solutions."

Claude also avoids the phrases on the owner's never-do list, which for Ray includes "reach out," "we're excited" and "solutions."

Email rows get no Canva design. The Jul 11 email, with the subject "Your service plan renews Aug 1," is written as text only.